# Where Does This Finding Go? A Placement Guide

An analyst's notes need sorting into the right part of an initiation report. This guide uses the template from the initiating-coverage skill in the equity-research plugin of Anthropic's anthropics/financial-services repository.

**The finding concerns a key executive.** It belongs in that person's bio under Management & Ownership. A previous job counts as prior experience and track record, and a degree counts as education or credentials. The other two bio elements are current role and responsibilities, and key accomplishments at the company.

**The finding concerns one major product.** Choose among five fields in Core Technology/Products. Features go in Description, use cases in Target Customers, typical contract values in Pricing Model, comparisons with alternatives in Competitive Positioning, and customers, revenue and growth metrics in Traction.

**The finding concerns the platform or an unreleased feature.** The core technology goes in the technology overview, and features in development go in the product roadmap. Both sit in Core Technology/Products.

**The finding measures customer value or loyalty.** Use Customer Economics, within Customers & Distribution. It holds four measures: churn rates, expansion rates, net retention rate and the LTV/CAC ratio, which compares customer lifetime value with customer acquisition cost.

**The finding explains how revenue gets from today's level to the forecast.** It feeds the revenue build-up visual in the Financial Projections part of Growth Outlook.

**The finding describes an alternative outcome.** Place it in the scenario analysis, also in Financial Projections, where a table or chart sets out Bear, Base and Bull case projections.